Email setup for self-hosted Claude Managed Agents has two prerequisites. The first is a release that contains risk detection, the feature that sends the alerts, so upgrade every server before you start. The second is an SMTP server that offers STARTTLS and presents a certificate your server trusts; a certificate authority of your own can be made trusted. Your server also needs a direct path to the SMTP server on port 587, unless you configure a different port.